**Scope of the extended thinking migration**

The extended thinking migration on the Claude API is the move from a fixed thinking budget to adaptive thinking. It concerns requests that set `thinking.type` to `"enabled"` together with `budget_tokens`, and it applies in two cases. The first is a request sent to Claude Opus 4.6 or Claude Sonnet 4.6: it still works, but extended thinking is deprecated on those two models. The second is a request that is moving to a Claude 4.7 or later model, where `"enabled"` produces a 400 error.